**Q: Two teammates gave me opposite EFS instructions. One says tick the card while creating the workspace, the other says leave it alone. Who's right?**

Each is right for a different kind of organization. For Enterprise Frontier Safeguards (EFS, in beta) on Claude Platform on AWS, the order depends on whether you have a Legacy Zero Data Retention (ZDR) arrangement.

- **With Legacy ZDR:** add the bucket first, confirm it passes **Test setup**, then create the workspace and select the **Enterprise Frontier Safeguards** card during creation.
- **Without Legacy ZDR:** create the workspace first and leave the card unselected. The card needs your bucket, which you add after the workspace exists. Send no requests to the workspace until EFS is turned on for it.